The example account tracking prompt for Claude Cowork asks for a health summary of a customer named Northwind. It lists four sources, says where to write the result, limits the status to three colors with a short reason, and asks for two actions:

```
From the usage data, open Zendesk tickets, NPS responses, and success plan for Northwind, write the account health summary to the account folder: call it red, yellow, or green with the reason in one or two sentences, then the two actions to take this week.
```